The owner of a small bakery keeps his website in WeWeb, a no-code editor, and wants a new page for holiday orders, with a few blocks of content on it. He asks whether Claude can help with that kind of layout work. The WeWeb plugin in the Claude marketplace, whose listing says it lets users use all the features of WeWeb's no-code editor through Claude, includes three tools for building pages:

- createPage
- addSection
- addElements

Going by their names, these match the three steps of his job: createPage for the holiday page itself, addSection for the blocks that divide it, and addElements for the items placed on it. He can add the plugin with the "Add to Claude" button at claude.com/marketplace/plugins/weweb.